A construction firm invites outside subcontractors into some Slack channels, and its office manager asks where she can check how Claude is set to act while those visitors are present. The Anthropic Terraform provider's `anthropic_beta_claude_tag_slack_workspace` data source reports it as `settings.guest_policy`, which describes what Claude does in a channel while a Slack guest is in it.

The attribute is read-only and has three nested attributes: `allow`, `channel_only` and `restrict`. The nearest settings level that sets the guest policy decides it. Read without `include_inherited`, the data source shows what the workspace itself stores. With `include_inherited = true`, it shows the policy that applies once the organization's Slack defaults are taken into account, and `sources.guest_policy` names the settings level it comes from.